**Just triggered a test tool call through our Claude Enterprise MCP tunnel on Kubernetes. Which log shows whether it reached my server?**

Read the log of `mcp-proxy`, the tunnel stack's proxy container. Run this no later than 2 minutes after the call, since the command only looks back that far:

```bash
kubectl -n mcp-tunnel logs -l app.kubernetes.io/component=gateway \
  -c mcp-proxy --prefix --tail=-1 --since=2m | grep "request completed"
```

Among the matches, pick the line whose `request_host` field holds the connector's hostname, for example `docs.abc123.tunnel.anthropic.com`. The `status` field on that line carries the response from your MCP server. A `200` or `202` at the time of the request means the tunnel works.